A solutions architect named Tomás has to explain to his team how traffic will flow between Zoom and the app they are about to build, and what language it will be written in.

The rivet-sdk skill in the partner-built Zoom plugin (anthropics/knowledge-work-plugins) describes the architecture of an app built on Zoom Rivet, a library that combines auth, webhooks and REST calls in module clients. A Rivet app is a Node.js/TypeScript app. It handles OAuth install and token exchange with the Zoom Marketplace app configuration, and it receives webhooks as `POST /zoom/events`.

Inside the app sit the module clients, each exposing two surfaces. The `webEventConsumer` deals with incoming events, and the `endpoints.*` REST wrappers call the Zoom APIs. Tomás can therefore describe three flows: the install and token exchange, inbound webhooks, and outbound API calls.